The beta header `compact-2026-09-04` belongs on the Claude API on-demand compaction request and on every later request carrying the signed `compaction` block. Omitting it yields different 400s. On the compaction request, the message says the parameter `requires anthropic-beta: compact-2026-09-04`. On a later request, a validation error says `compaction` is not one of the expected content block types and never mentions the header. In Python, a follow-up turn looks like this:

```python
response = client.beta.messages.create(
    model="claude-opus-5-6",
    max_tokens=8192,
    betas=["compact-2026-09-04"],
    messages=history,  # starts with the compaction block
)
```